**Reading a work queue's statistics with AWS credentials**

AWS credentials and SigV4 signing authenticate this curl request for the statistics of an environment's work queue:

```bash
curl https://aws-external-anthropic.$AWS_REGION.api.aws/v1/environments/$ENVIRONMENT_ID/work/stats \
    -H 'anthropic-version: 2026-10-21' \
    -H 'anthropic-beta: managed-agents-2026-04-01' \
    --aws-sigv4 "aws:amz:$AWS_REGION:aws-external-anthropic" \
    --user "$AWS_ACCESS_KEY_ID:$AWS_SECRET_ACCESS_KEY" \
    -H "x-amz-security-token: $AWS_SESSION_TOKEN" \
    -H "anthropic-workspace-id: $ANTHROPIC_AWS_WORKSPACE_ID"
```

`$AWS_REGION` appears in both the host name and the signing string. `x-amz-security-token` carries the session token, and `anthropic-workspace-id` carries the workspace ID. The command is the Claude Platform on AWS form of the beta Get Queue Statistics call.